**Cookies and API keys in headers reach Anthropic by default**

Suppose a Claude Tag session in a self-hosted environment sends an API key in a header other than `Authorization`, or sends a cookie. With default settings, Anthropic receives those values, along with the entire query string and every other header that isn't removed. They travel in the check, the description of a request that the self-hosted Agent Proxy (public beta) sends Anthropic ahead of forwarding. The same message reports method, scheme, host, port, path, and content length, plus a session credential, a random request ID, and the proxy's supported features.